**Q: If I point Claude Desktop at our own search index, the model provider never sees what gets searched, correct?**

That's not correct. In Claude Desktop on third-party (3P), the model emits the search call, so the query is part of the conversation and is visible to your inference provider in every web search option. The query also goes to whichever search backend you configured.

What you can control is where the backend runs. To keep it inside your network, configure the built-in `websearch` server with `provider: "custom"`, or use a self-hosted MCP server, and point it at a search index that runs inside your boundary. The inference provider still sees the query as conversation content.